**Q: I configured `gcpAuthRefresh`, yet Claude Code sometimes doesn't run it. Is it broken?**

Probably not, since skipping is built in. `gcpAuthRefresh` is the setting that holds the command Claude Code runs to renew GCP credentials for Google Cloud's Agent Platform (formerly Vertex AI). Before running it, Claude Code tests your current credentials by requesting an access token. If that succeeds, the credentials aren't expired and the command is skipped. The check also has a five-second limit: when it doesn't finish in that time, Claude Code skips the command too, and runs it only after a request actually fails with a credential error.